**Q: Can I get rid of lines like "Cooked for 1m 6s" in Claude Code? Separately, when I accept a permission prompt, is there any way to add a comment?**

Claude Code 2.1.7, released January 14, 2026, covered both requests.

A line such as "Cooked for 1m 6s" is a turn duration message. That release added the `showTurnDuration` setting to hide those messages.

As for comments, 2.1.7 added the ability to provide feedback when accepting permission prompts. You no longer had to accept silently: you could approve the request and give feedback along with it. If you can't find either option, run `claude --version` and check that you are on 2.1.7 or later.